At an auction house, a Python job has Claude draft lot descriptions overnight, while a C# desktop tool lets catalogers request rewrites. Neither program leaves any record of its model calls, and one developer has been asked to fix both.

OpenTelemetry tracing in the Anthropic SDK is available in both languages, emitting a span (a record of one operation) per request. Each program needs the latest Anthropic SDK. Since neither uses the OpenTelemetry SDK yet, each also installs it with a console exporter that prints spans.

For the Python job:

```bash
pip install --upgrade anthropic
pip install opentelemetry-sdk
```

For the C# tool:

```bash
dotnet add package Anthropic
dotnet add package OpenTelemetry.Exporter.Console
```

The second line in each pair applies only to an application new to OpenTelemetry. One that already uses the OpenTelemetry SDK runs just the first.